**Q: We run on Claude Platform on AWS. Do I still create an Anthropic Admin API key for admin automation?**

No. On Claude Platform on AWS, you use that platform's own credentials in place of an Admin API key, which is the key type that programs otherwise hold to manage and report on an organization. The same rule applies on Claude Models on Google Cloud (Anthropic managed): the platform's credentials take the place of the Admin API key there too. Before you write the automation, check which Admin API endpoints can be called on your cloud platform. If you also want the Compliance API's Activity Feed, check how it is set up for that platform.